Linux is the platform to use: Windows is not supported, and macOS has not been tested. On that machine, Claude Science must be available, the Delegation option must be switched on in the session settings menu, and Python 3 must have numpy, scipy and pandas. These are prerequisites that the README lists for running Clinical Trial Forecast, the trial-success forecasting skill in Anthropic's `anthropics/life-sciences` repository.